**Q: What does the Claude Enterprise cost report send back at the top level, and do I have to set a version header?**

The `anthropic-version` header is optional on `GET /v1/organizations/analytics/cost_report`. This legacy endpoint is available to organizations on a Claude Enterprise plan and needs an API key with the `read:analytics` scope. New integrations should use `GET /v1/organizations/analytics/cost` instead.

The response has five top-level fields. `data` is the array of time buckets, `data_refreshed_at` is the timestamp of the newest data refresh the request reads, `has_more` says whether another page exists, `next_page` is the cursor for that page, and `organization_id` identifies the organization.

```bash
curl -G https://api.anthropic.com/v1/organizations/analytics/cost_report \
    -H 'anthropic-version: 2026-10-21' \
    -H "Authorization: Bearer $ANTHROPIC_API_KEY" \
    -d 'starting_at=2026-09-01T00:00:00Z'
```